**Q: I assumed that everyone joining through Zoom's web SDK has to supply an email address. Is that one of the required fields?**

A: Only for webinars. The Zoom plugin's zoom-meeting-sdk-web skill lists three required parameters for `ZoomMtg.join()` in Client View, the full-page option of the Zoom Meeting SDK for Web: `signature` (the JWT signature from your backend), `meetingNumber` (a string or a number) and `userName`. The `userEmail` parameter appears among the optional ones, with the note that it is required for webinars. The other optional parameter listed with it is `customerKey`, a custom identifier of at most 36 characters.

```javascript
ZoomMtg.join({
  signature: signature,
  meetingNumber: '1234567890',
  userName: 'User Name',
  success: (res) => console.log('Joined meeting:', res),
  error: (err) => console.error('Join error:', err),
});
```